**MIME type handling in an MCP client**

MIME type handling is part of implementing resource reading in a Model Context Protocol (MCP) client. Resources are the read-only data that an MCP server exposes, and the client is the side that consumes them. To read resources properly, the client needs to handle MIME types, the labels that identify a content format, for JSON content and for text content.